**I'd like to store a short record of every Access Transparency verification run. What details does `axt-verify` hand me to store?**

Its report on the transparency log (in beta) has these parts:

- your origin, the log's fixed name
- the tree size and root hash of the checkpoint it verified
- the tree size that the append-only check started from
- a count of events for each outcome: Verified, Pending, Not logged and Failed

Verified has a precise meaning: a leaf rebuilt from the event you were served is committed at that event's index in the signed log. For storage or parsing, pass `--json`, which produces the same report as one JSON object on each line.